Developers at a game studio use Claude from their terminals. While the studio was on Claude Enterprise, the tooling lead set the rules for them centrally. After the first team switches to the studio's cloud account, he notices those rules no longer take effect for them.

This is expected for the Claude Code CLI. Server-managed settings don't apply on a cloud provider, so a studio moving from Claude Enterprise to Claude Desktop on 3P (a third-party provider such as Amazon Bedrock, Google Cloud's Agent Platform, or Microsoft Foundry) has to deliver CLI policy another way.

He has three delivery routes: a file, a macOS profile, or the Windows registry. For a studio with both kinds of machine, he could use a profile for the Macs and the registry for the Windows workstations.